While searching old records, a quality technician at a casting supplier finds that the same defect appeared before and that the earlier fix failed. She is unsure whether this history belongs in what the customer reads.

It does, according to the root-cause-capa skill in Anthropic's Claude for Manufacturing plugin. Its rule for a customer-facing 8D problem-solving report is "A recurrence stays in." If the problem has happened before and the previous fix did not hold, the customer is entitled to know. The skill calls removing that fact misrepresentation rather than redaction, and says it is the thing that ends a supplier relationship when it comes out later, adding "as it does".

The technician should separate two kinds of history. Unrelated nonconformance reports that surfaced during the search come out of the customer version. The earlier occurrence of this same problem remains.